**Troubleshooting: joining a Claude Team or Enterprise organization by invite link**

In the normal flow, you click the invite link that your admin shared, sign up or log in if you aren't logged in, and have your email domain checked against the organization's allowed domains. After the domain is verified, you are usually added automatically at the lowest available seat tier. The entries below cover other outcomes.

**An error appears after you log in.** Your email domain may not match. Only addresses on the organization's allowed domains list can join by link. Contact your admin if you believe the error is incorrect.

**The link no longer works.** An admin may have disabled or regenerated it. Disabling invalidates all existing links at once and blocks joining by link until it is re-enabled, while regenerating replaces the previous link with a new one immediately. Ask your admin to share a new link.

**A message says your request was sent to your admin.** This message appears when the organization has reached its seat limit. You have not been added yet, and an admin can approve the request once a seat is free.

**You land in the chat interface with no joining step.** People who already belong to the organization are redirected there automatically.

**You already have a personal Claude account on the same email address.** You can close the personal account or keep both. Keeping both is not an option if your organization has claimed your account.